Should earlier reasoning in a Claude API conversation be kept at a discount or removed? Keeping it preserves what Claude worked out and bills previous turns, thinking included, at the model's own cache read rate. That route is prompt caching, and it depends on unchanged thinking settings. Removing it costs Claude the reasoning and causes a cache miss from the first removed block onward. That route is thinking block clearing.